**Q: People keep telling me to "use prompt engineering techniques" with Claude, but nobody ever names one. Could you give me something concrete to look into?**

Two techniques to look into are multishot prompting and structuring your prompt with XML tags. Both belong to prompt engineering, the set of best practices that help Claude understand exactly what you are asking for and how you want it to respond. They are examples from a larger toolkit, which contains many other approaches as well. Keep in mind that these techniques are about writing and improving the prompt. To find out whether one of them made your prompt better, you need prompt evaluation, meaning automated testing that gives objective metrics.